A property-management firm is building a back-office helper that copies maintenance tickets into a desktop scheduling program. The developer works on Claude Platform on AWS and had pencilled in Claude Mythos 5.1 for the clicking and typing.

Such a helper calls for the computer use tool, which equips Claude with screenshots and mouse and keyboard control through the Messages API. On Claude Platform on AWS, no Claude Mythos model is listed for it, so the pick should come from another family. The tool is available there for these eleven models:

- Fable: Claude Fable 5.2, Claude Fable 5.1, Claude Fable 5
- Opus: Claude Opus 5.6, Claude Opus 5.5, Claude Opus 5, Claude Opus 4.8
- Sonnet: Claude Sonnet 5.6, Claude Sonnet 5.5, Claude Sonnet 5
- Haiku: Claude Haiku 5.5